A two-person team runs a Rust service that drafts replies to customer emails for a bicycle shop. They have avoided updating the `anthropic` crate for months because neither of them knows how to tell a routine release from one that could break the build.

The version number is the thing to read. The Anthropic Rust SDK follows semantic versioning (SemVer), a convention in which the version number signals compatibility, and it uses the definition that Cargo gives. Those rules are at https://doc.rust-lang.org/cargo/reference/semver.html, so the team can judge SDK releases by Cargo's definition without learning a separate scheme.

One condition matters for them now. The Rust SDK is in beta, and minor releases before version 1.0 can include breaking changes. While the crate is below 1.0, the team should treat a new minor version as an update that may require changes to their code, and test it before deploying.